**What can lowering effort on the same Claude model save? Real measurements, please.**

One data point comes from an eval-driven cost search on a frontier-hard workload, where the starting tier failed the quality floor at low effort and passed at medium. That medium-effort winner cost 46% less than the same model at its high effort setting, measured as a mean over fresh runs. The single cheapest pass during selection had suggested 50%, which is the number to avoid reporting. Two cautions apply. The costs came from the eval harness's token ledger, and the reductions are a few points smaller when cached tokens are priced the way the Claude API bills them. The winner was also noisier in quality than the baseline. Treat 46% as a shape to anticipate and re-measure on your eval.